**`migrated_user_email` and `migrated_user_id`**

`migrated_user_email` and `migrated_user_id` identify the user whose personal Claude account is migrating into an organization, in activity records from the Claude Compliance API's `GET /v1/compliance/activities` endpoint. The first holds the email address and the second holds a tagged ID such as `user_...`. On `account_migration_started`, both fields are always present as strings. On `account_migration_completed` and `account_migration_failed`, both are optional and nullable, and they are filled in only when the value is known.